An outside collaborator who accepted an email invitation to a Claude artifact can lose access even though the invitation still exists. On Team and Enterprise plans this happens when an Owner switches off Email invitations outside your organization, and access returns once the setting is on again. The 30-day clock on unaccepted invitations does not pause during that time: a pending invitation expires 30 days from its send date regardless.